An IT architect at a manufacturer wants every AI coding request tied to a known employee, and she asks what she would have to deploy. The Claude apps gateway does this. It is a self-hosted service, shipped in the same `claude` binary that her developers already use. It runs in her organization's own Google Cloud project, positioned between Claude Code and Claude on Google Cloud. Developers sign in through the organization's identity provider (IdP), such as Google Workspace, so every request carries a verified identity. That verified identity is what lets her set model allowlists per IdP group, along with spend caps per user, IdP group or organization, by day, week or month.